**We've tweaked our Claude Managed Agents agent a bunch of times and lost track. Can I pull its history from Ruby, with dates?**

You can. Each update that changes an agent creates a new version, and the Ruby SDK lists them through `client.beta.agents.versions.list`, which takes the agent ID. Chain `auto_paging_each` onto it to iterate over all versions:

```ruby
client.beta.agents.versions.list(agent.id).auto_paging_each do |version|
  puts "Version #{version.version}: #{version.updated_at.iso8601}"
end
```

Every item yielded to the block exposes `version` and an `updated_at` timestamp. Calling `.iso8601` on the timestamp formats it for printing or logging. In the snippet, `client` is an `Anthropic::Client` and `agent.id` is the ID returned when the agent was created.